**Can a tool stay in chat but disappear from desktop coding sessions?**

Lucía manages Claude for a marketing agency. She wants account managers to keep sending campaign messages through an integration in claude.ai chat, while developers using Claude Code in the Claude desktop app lose that ability.

The organization's `blocked` control can't make that split. The integration is a claude.ai connector, an MCP server connected through claude.ai, and `blocked` is a per-tool setting that keeps a tool away from Claude. The desktop app and claude.ai chat apply the same `blocked` setting that Claude Code does. Once Lucía blocks the sending tool, Claude can't use it in any of them, so withholding it from the desktop app's sessions also removes it from chat.

Blocking every tool on a connector has a further effect: the desktop app skips that connector.